**Q: New here. How do I get Claude to start working on something in Slack? Is there a command or a form?**

You only need a message. With Claude Tag, anyone in the Slack channel starts a working session by typing `@Claude` and saying what they need in that same message. The need can be a question to answer, a task to run, or a problem to dig into. For example:

```
@Claude where are we on launch prep? Pull together what's still open from this channel.
```

That one line is the entire step. Put the mention and the request together in a single message, since typing `@Claude` in a message that asks for something is what starts the session.